**Code review: a customized Linked billing button**

A pull request adds the "Link your Claude organization" button for Linked billing, part of the Claude Platform OAuth beta, to a site's navigation bar. It changes these CSS lines:

```css
.claude-button {
  font: 500 1.25rem/1.4286 ui-sans-serif, system-ui, -apple-system, "Segoe UI",
    Roboto, "Helvetica Neue", Arial, sans-serif;
  font-size: 0.875rem;
}
.claude-button path { fill: #141413; }
.nav a { padding: 0; }
```

**Resizing.** The size was edited in the wrong place. Restore `0.875rem` inside the `font` line and put the new value in `font-size`, the only line meant to change. Dimensions such as `min-height: calc(40em / 14)` follow the pattern `calc(Nem / 14)`, where N is the pixel value at 14-pixel text, so they track `font-size`.

**Logo color.** The logo must be `#D97757`, and that holds for the light button and the dark button alike. Size and the light or dark choice are the only permitted changes. Colors, font, and the logo's size relative to the words are fixed.

**Navigation rule.** A site rule like `.nav a` can override the button's styles, here its padding, so the result no longer matches the specified design. Have the rule skip anything with the `claude-button` class.

The corrected lines are:

```css
.claude-button {
  font: 500 0.875rem/1.4286 ui-sans-serif, system-ui, -apple-system, "Segoe UI",
    Roboto, "Helvetica Neue", Arial, sans-serif;
  font-size: 1.25rem;
}
.claude-button path { fill: #D97757; }
.nav a:not(.claude-button) { padding: 0; }
```